**Fewer tokens always means a smaller Claude API bill, right? I'm planning to switch on every trimming feature at once.**

That assumption doesn't hold. Token-trimming levers on the Claude Platform, such as tool search, context editing and compaction, interact with one another and with the prompt cache. When Anthropic measured them, some didn't save money.

The cache explains part of this. It matches the request's prefix byte for byte, so a change invalidates everything after it, and the affected part is written again instead of being read cheaply. A context editing clear, for example, costs a cache write.

Evaluate each lever by its net effect on cost. After every change, use cache diagnostics, which shows where a prefix diverged, to confirm that your cached prefix survived.